**Contextual suggestions**

Contextual suggestions are a feature of Claude in Chrome, the browser extension that lets Claude read, click, and navigate websites on paid plans (Pro, Max, Ultra, Team, and Enterprise). The feature offers prompt suggestions and helpful tips. What it offers is based on the website the user is visiting, which provides a starting point for working with Claude.